**Fifteen, eighteen, nineteen: counting the models behind programmatic tool calling**

Three numbers describe how far programmatic tool calling reaches across Claude's platforms. The feature lets Claude write code that calls a developer's tools from inside a code execution container, with no model round trip per call. It is used through the Messages API and needs the code execution tool at version `code_execution_20260120` or later.

The base number is 15. That many models support the feature on every platform that offers it: three Fable models, seven Opus models, four Sonnet models and one Haiku model. The Fable trio is Claude Fable 5.2, Claude Fable 5.1 and Claude Fable 5, and each works on the Claude API, Claude Platform on AWS, Claude Models on Google Cloud (Anthropic managed) and Microsoft Foundry (hosted on Anthropic).

Claude Platform on AWS stops at that base. Its 15 models make up the shortest list of the four platforms, and no Claude Mythos model is on it.

Adding Claude Mythos 5.2, Claude Mythos 5.1 and Claude Mythos 5 brings the count to 18. Claude Models on Google Cloud (Anthropic managed) and Microsoft Foundry (hosted on Anthropic) both use this list, and it is identical on the two.

One more model, Claude Mythos Preview, makes 19. Only the Claude API reaches that total, which gives it the broadest model support and all four Mythos models.

Every step from 15 to 19 adds a Mythos model. Mythos is the only family in which the platform lists diverge, so comparing two platforms for this feature comes down to comparing their Mythos entries.